An agency cannot link Claude Desktop straight to its own identity provider when the app runs on Claude for Government. Users do reach that provider, but by way of the sign-in page on the Claude for Government host. For this reason, profile keys that describe a separate sign-in provider have no place in a Claude for Government device profile. `bootstrapOidc` and `inferenceGatewayOidc` are two such keys, and both should stay unset because they do not work in this deployment.